Python variable bindings and other interpreter state can carry over from one Claude Messages API request to another when the requests reuse the same container. This is called REPL state persistence, and it applies when programmatic tool calling is used. It is what the code execution tool version `code_execution_20260120`, typed as `CodeExecutionTool20260120`, adds on top of `code_execution_20250825`. A second type, `CodeExecutionTool20260521`, is likewise documented as "Code execution tool with REPL state persistence."